**Tool use (Anthropic course)**

Tool use is the fifth and last course in the order suggested by Anthropic's GitHub repository anthropics/courses. According to the README, it "teaches everything you need to know to implement tool use successfully in your workflows with Claude." It follows Prompt evaluations, the fourth of the repository's five educational courses.